**Missing Claude for M365 chat history on Windows**

Claude for M365 chat history on Windows is kept in a store that is split by signed-in Office account. If the history appears to be missing, check which Office account is signed in before trying anything else. Signing back in to the original Office account brings the history back, and nothing needs to be copied or repaired.